# Adding a silence counter to a Claude Fable 5.2 agent harness

A harness is the code that sends Claude API requests, runs tools, and returns their results to the model. During long runs of tool calls, Claude Fable 5.2 sometimes writes little for the user to read. The harness can detect this and prompt an update, provided the platform supports mid-conversation system messages.

1. **Make updates visible.** Set `thinking.display` to `"updates"` (beta, header `thinking-display-updates-2026-08-18`) or to `"summarized"`. The default, `"omitted"`, empties every `thinking` block, which makes it unusable for counting.
2. **Classify each tool-calling step.** A step is silent when it has no `text` block and no `thinking` block that contains text. Track how many silent steps occur consecutively.
3. **Append the reminder.** After several silent steps in a row, add a turn-scoped system message after the latest tool results. Turn scoping uses `clear_at: "next_user_message"` and is in beta behind the `mid-conversation-system-clear-at-2026-08-21` header. The suggested wording is:

```text
The user hasn't heard from you in a while: say in a few words what you're doing, then continue.
```

4. **Keep what you appended.** Every reminder stays in `messages`, word for word, on all later requests. Deleting or rephrasing one counts as editing an earlier turn, and the thinking blocks that come after it become invalid.

Anthropic tried this reminder with Claude Fable 5.2 on multi-turn coding tasks. The longest stretch of silence fell by about half, and neither token use nor elapsed time rose noticeably.